**I've used the Zoom Meeting SDK before. Where did `IMeetingService` and the controllers go in the Video SDK on Windows?**

The two SDKs have different root objects and different names for the objects that expose features. The singleton hierarchy guide for the Windows Video SDK, part of the partner-built Zoom plugin in the anthropics/knowledge-work-plugins repository, compares them directly. In the Meeting SDK, the root is `IMeetingService`, and features are reached through controllers such as `GetMeetingAudioController()`. In the Video SDK, the root is `IZoomVideoSDK`, and features are reached through helpers such as `getAudioHelper()`. So code that asked for an audio controller in the Meeting SDK asks the `IZoomVideoSDK` object for the audio helper in the Video SDK:

```cpp
sdk->getAudioHelper()->startAudio();
```